Before his team adopts a new assistant for their Oracle data platform, a platform administrator wants one question answered: when someone types a request, what tool actually carries it out? He would rather know this up front than discover it after the rollout.

For the Oracle AI Data Platform Workbench Engineer Agent, a Claude Code plugin made by Oracle, the answer is in the marketplace listing: "Runs via the official Oracle aidp CLI." A CLI is a command-line interface, and `aidp` matches the abbreviation AIDP, for Oracle AI Data Platform.

So the plugin, a 37-skill agent that operates the Spark/Delta lakehouse in natural language, runs through Oracle's own `aidp` command-line tool. The administrator can note that in his review, and he can follow the listing's link to the plugin source to read further.